**What `not_applicable` means for an upload's labels (Inference hooks)**

`not_applicable` is the `sensitivity_labels.type` that Anthropic reports when it doesn't read Microsoft Purview sensitivity labels from that kind of file. Images and text files are examples. The value has no `reason` field. It shows up in a file frame, the request that Inference hooks sends to a Claude Enterprise organization's AI security server before a covered upload is stored or reaches Claude. File checks are in beta.

```json
{ "type": "not_applicable" }
```